EDR install records, which Claude Desktop sends to an OpenTelemetry collector about installing an endpoint detection and response sensor in Claude's virtual machine, are not guaranteed to arrive. Claude Desktop sends each batch once and drops it if the collector doesn't accept it. A record can also be lost when the app quits. A missing record therefore proves nothing about whether the install succeeded or failed.